**Zoom breakout room capacity limits**

The Zoom plugin's breakout rooms reference gives capacity limits for two account types. A Standard account supports a maximum of 50 breakout rooms and 500 participants in total. With the Large Meeting Add-on, the maximums are 100 rooms and 1,000 participants in total. Both the room count and the participant count for the add-on are therefore double the Standard figures.